# Review of a settings change: approval modes in Claude Desktop on 3P

A colleague proposes setting two keys to `true` for a deployment of Claude Desktop on third-party (3P), the mode that sends inference to the organization's own configured provider. The keys are `autoModeEnabled` and `skipApprovalsEnabled`. The stated aim is that "all tasks will start in Auto and users get a skip option." The reviewer's comments follow.

**On `autoModeEnabled`.** The aim overstates the effect. Setting the key to `true` makes a task in the Claude tab *offer* the **Auto** mode, and Auto needs a model that supports it. New tasks do not all begin in Auto. Each starts in the mode its user last picked on the device, or in **Manual** when nothing has been picked.

**On scheduled tasks.** These have their own permission mode, so "all tasks" should be reworded.

**On `skipApprovalsEnabled`.** This key makes Claude tab tasks offer **Skip all approvals**, and it applies to Claude Desktop 20.3155.0 or later. Please state the version in the proposal.

**On the wider picture.** Both keys are set by an administrator, so list them next to the other administration features that 3P provides: the admin console, feature toggles, auto-updates, user management via UI, RBAC (role-based access control) and per-user usage caps. The same set includes endpoint or gateway configuration, an MCP server allowlist, skill scanning, and distribution of skills, hooks and plugins. It also covers a status line, an organization announcement, ready-made projects and incognito chats for users, and data retention policies.